Leaving a dated comment on a task is one of the actions open to Claude, along with going back to fix a comment that Claude itself wrote. The correcting ability, as listed, applies to Claude's own comments. Both actions require a connection to Taskaid, the workspace for managing tasks and planning days that a user adds from the Claude marketplace and shares among connected assistants.